A typical automatic-caching call in the Claude API TypeScript SDK has five parameters: `model`, `max_tokens`, `cache_control`, `system` and `messages`. The system prompt about a large document is an ordinary string, and the user turn asks for a summary. The top-level `cache_control` makes the API cache the last cacheable block in the request.

```typescript
const response = await client.messages.create({
  model: "claude-opus-5-6",
  max_tokens: 16000,
  cache_control: { type: "ephemeral" },
  system: "You are an expert on this large document...",
  messages: [{ role: "user", content: "Summarize the key points" }],
});
```